A runbook written last week at a fleet-maintenance software firm names the company's original Claude organization in every step. During enrollment in Anthropic's safeguards program, though, the portal set up a different organization for serving customers, and the engineer holding the runbook isn't sure which to follow.

The runbook needs updating. When the Verification Portal creates or links another organization for customer use during Enterprise Frontier Safeguards (EFS) setup, the remaining steps happen in that organization. The engineer selects it in the Claude Console to check access, connect the bucket and create the workspace on Claude Platform.

A related case calls for a halt. An organization that processes protected health information (PHI) doesn't get EFS. If a company's organization processes PHI and the portal offers no other organization, the company stops and asks its Anthropic account team.